**A thread response that comes back without a token**

Not every response on a Claude API message thread provides a resumption token, the value used to continue a paused turn. An application should check for the token instead of assuming that it exists, even when Resumable Messages (beta) is set up correctly. Correct setup on a thread means that each request, with no exceptions, carries a pair of beta headers: `resumption-2026-10-08` and `message-threads-2026-08-12`.